**Q: Is it fair to say a Claude Code check stops being just my personal tool once it runs on every PR?**

Yes, and Delba de Oliveira frames it that way in her July 22, 2026 article on verification loops in Claude Code. She writes that running on every pull request is where verification stops being personal infrastructure and becomes team infrastructure. Her illustration is a check you wrote down to save yourself two minutes a week, which now saves everyone two minutes a week, on every change. The skills, rubrics and standards stay the same but apply without depending on the author's diligence. She recommends waiting until the chain of skills is solid, since each adjustment to a PR-wide gate is visible to the team.